# Briefing: The Figures Headstart Reports From Using Claude

**Subject.** Headstart, an AI-native software development company, is profiled in an Anthropic customer case study for the Claude Platform. The figures below come from that case study and from Headstart co-founder Nicole Hedley.

**Headline results.** The case study credits Claude with three outcomes at Headstart. Software development became 10-100x faster, Claude wrote 90-97% of client code, and project timelines fell from months to weeks.

**Division of labor.** Hedley tied the code share to how she spends her own time: "Claude does 90 to 97% of the code implementation so I can focus my time on architecture design & problem solving."

**Accuracy on large codebases.** Headstart previously used RAG, or retrieval-augmented generation, a method that fetches selected material and supplies it to a model. A context window is the amount of content a model can take in at once. Hedley said that when Claude's 200K context window was released, the team removed the whole RAG system and placed the content directly in the context window. By her account, accuracy rose from 60 percent to 98 percent, and the result was "quicker, cheaper, better, everything."

**Client timelines.** According to the case study, Headstart can quote timelines 10x faster than the industry standard and consistently delivers on them. In one project, which the case study called recent, the client's CTO had estimated 4-8 months of work, and Headstart completed it in two weeks.